At least half a day of manual work is what Anthropic's Jackie Bow estimated for a typical data governance review, which involves access log queries, permission cross-checks and a look at document classifications. In a demonstration by her team, the question was whether three contractors had accessed documents they shouldn't have during the past two months. Claude planned the investigation, wrote the queries and delivered a summary and recommendations within minutes, with every query it ran fully visible. The platform on display was CLUE (Claude Looks Up Evidence).